A contractor team at an architecture software company has finished its project, and Aisha is cleaning up. She wants to remove the team's special Claude Code settings and wonders whether she must also take the team out of the priority list as a second step.

She doesn't. In the beta Claude Code Managed Settings API, one request does both:

```
DELETE /v1/organizations/claude_code/managed_settings/rbac_groups/{rbac_group_id}
```

Here `rbac_group_id` identifies the contractors' RBAC Group, the group those members belong to. The DELETE removes that group's Claude Code managed settings and also removes the group from `rbac_group_order`, the organization's ordering of RBAC Groups. One condition applies: deleting group settings is refused once the organization has reached its settings history limit, the cap on stored versions of its settings documents.